**Regression-testing the configuration that steers an agent**

CLAUDE.md, skills and hooks steer what Claude does, so a change to any of them warrants the same regression testing as a code change. If an edit to a skill lowers the pass rate, it is reviewed before merging, since the pass-rate threshold acts as a merge check. Approval rests with the team that owns the change, and logged runs allow comparison over time. Anthropic's AI-native SDLC playbook (August 21, 2026) assigns this job to the agent eval suite, run non-interactively in CI both on a schedule and whenever that configuration changes.